Capabilities comparable to those of Anthropic's commercial customers, with no compromise on compliance requirements, are what Anthropic says government agencies can access. By its account, new capabilities generally reach these agencies on the same release cadence that commercial customers follow. The coding and agentic work capabilities in question come through a FedRAMP High authorized environment, on the platform called Claude for Government.